While reviewing a colleague's pull request, Rafael sees that the confirmation for a removed bulk Claude job contains the same long identifier twice, under two different names. The colleague picked the shorter name, and Rafael wonders whether the choice matters.

It does. The Claude API's Delete a Message Batch endpoint returns a `DeletedMessageBatch` object in which `id` is deprecated. The field to use instead is `message_batch_id`.

```json
{
  "id": "msgbatch_013Zva2CMHLNnXjNJJKqJ2EF",
  "message_batch_id": "msgbatch_013Zva2CMHLNnXjNJJKqJ2EF",
  "type": "message_batch_deleted"
}
```

Switching is a small change, because `id` always has the same value as `message_batch_id`: the ID of the Message Batch. Rafael asks his colleague to read `message_batch_id` from the response. The value that their code stores stays identical, and the code no longer depends on a deprecated field.